`name`, `description` and `input_schema` make up a user-defined tool in a Claude Messages API request, passed in the `tools` parameter. It is a client tool, so the developer's application runs it. Claude uses the description when deciding whether to call the tool, and the schema describes the arguments. In Python:

```python
tools = [
    {
        "name": "get_weather",
        "description": "Get the current weather for a given location.",
        "input_schema": {
            "type": "object",
            "properties": {
                "location": {
                    "type": "string",
                    "description": "City and state, e.g. San Francisco, CA",
                }
            },
            "required": ["location"],
        },
    }
]
```